# Worked example: getting a Linux machine ready for a voice project

Suppose a developer on Linux has set up the ElevenLabs <> Claude cookbook from anthropics/claude-cookbooks, a voice assistant built on ElevenLabs speech APIs and Claude. She plans to extend it into one of two projects that the cookbook proposes. The Meeting Note-Taker would record and transcribe meetings in real time, then have Claude produce summaries, action items and key takeaways. The Language Learning Tutor would offer conversation practice in any language with real-time feedback, and the cookbook's idea is that Claude corrects pronunciation, suggests better phrasing and adjusts difficulty to the learner's skill level.

Her first run of the assistant cannot reach the microphone. For Linux, the cookbook says to check membership in the `audio` group, so she adds her account:

```bash
sudo usermod -a -G audio $USER
```

She logs out and back in, as the cookbook requires, and then runs its microphone test:

```bash
python -c "import sounddevice as sd; print(sd.query_devices())"
```

Recording now works, but the stream is interrupted partway through a reply. The cookbook's checklist for WebSocket connection failures has her confirm a stable internet connection, make sure the firewall allows WebSocket connections on port 443, disable her VPN or proxy for the moment, and look at the ElevenLabs dashboard to see whether her usage exceeds API rate limits. If the interruptions persisted after those checks, her next stop would be status.elevenlabs.io, the ElevenLabs Status page, for service updates.